**Subagents in Claude Code: visibility, limits, caching and effort**

A subagent is an agent that a Claude Code session uses to carry out part of a task and return a result. Two releases dated August 25, 2026 made subagent work easier to inspect and tune.

Visibility came first. Claude Code 2.1.243 added each subagent's model and effort level to `/tasks` and to the agent detail dialogs. A user comparing two subagent results could from then on see which model and effort level produced each one.

Effort levels also received a clearer error in that version. When effort `xhigh` or `max` was used with thinking turned off, the improved message named three things: the effort level, the setting that had disabled thinking, and `/effort high` as the fix.

Caching was split between the main conversation and its subagents. The 2.1.243 settings `promptCacheTtl` and `subagentPromptCacheTtl` control prompt cache TTL, the length of time the cache is kept. They were added so that users on an API key or a cloud provider could hold a 1-hour cache for the main conversation and leave subagents at 5 minutes.

Turn limits were addressed in Claude Code 2.1.246. A subagent can stop because it has hit its `maxTurns` limit before completing its task. Previously that result looked the same as a finished one. After the change, the returned output was marked as partial and carried a hint to continue the subagent via `SendMessage`.